**Q: I always understood `bypassPermissions` in the Claude Agent SDK to mean zero checks and everything runs. True?**

That overstates it. The permission mode is the fourth step of permission evaluation in the Claude Agent SDK, after hooks, deny rules and ask rules. In `bypassPermissions` mode, Claude Code approves each call that reaches that step, unless the call is one of the actions no mode auto-approves.

Some calls never get that far. A hook can deny a call outright. A matching deny rule denies the call even in `bypassPermissions` mode, and an applicable ask rule from settings.json still sends the call to your `canUseTool` callback, the function that handles calls needing approval.